The pagesjaunes plugin, which helps Claude users find local professionals in France, provides three tools. Its Claude marketplace listing names them as follows:

```
get_business_details_and_phone
search_businesses
search_businessesId_by_name
```

Two of the names begin with `search_`, and the remaining one begins with `get_`. The name `search_businessesId_by_name` has a capital I in `businessesId`, while the other two tool names are written entirely in lowercase with underscores.